**For our Zoom Contact Center integration, I'm planning to key state by engagement instead of keeping one global state object. Is that the recommended approach?**

Yes. The Contact Center Web preflight runbook, a checklist in the partner-built Zoom plugin in Anthropic's knowledge-work-plugins repository, says to track state by `engagementId`, the identifier of an engagement, and adds: "do not assume single engagement forever." It also advises keeping service and channel state isolated for each active engagement. Context-switch events need care too, because the runbook says to handle them without losing draft or chat workflow state, so a draft in progress should survive a switch.